Reviewing, verifying and deciding stay with a lawyer, while reading documents, applying the user's playbook, finding issues and drafting the memo fall to the software. Under this arrangement, what comes out is a cited, flagged and gated draft meant for attorney review, and it is not a legal conclusion. Anthropic states this split in the README for its Corporate Counsel Plugin, the `corporate-legal` plugin in the claude-for-legal GitHub repository.